`./agents/teardown.sh` in the road trip planner quickstart (anthropics/claude-quickstarts) is safe to re-run. An entry stays in `claude-lock.json`, the file that records the app's Claude Managed Agents resource IDs, only while its archive keeps failing. If a session will not archive, the planner's entry stays as well, because the next run finds that session by listing with the planner's ID.